Zanele is writing a Markdown file that makes Claude Code respond as a code-review coach. She copied the header from one of her subagent files, including `tools` and `model`, and wonders which lines belong.

Her file is an output style, a custom instruction set in `output-styles/*.md` that adjusts how Claude works. Like skills and subagents, it reads configuration from YAML frontmatter at the top of the file, but it has its own short list of four fields:

- `name`
- `description`
- `keep-coding-instructions`
- `force-for-plugin`

Neither `tools` nor `model` is an output style field, so Zanele removes both. She keeps the file in `.claude/output-styles/` for this project, or in `~/.claude/output-styles/` to have the style in every project on her machine.